The `fields.json` format for non-fillable PDF forms, defined in FORMS.md of the PDF skill in the research-agent demo (anthropics/claude-agent-sdk-demos), has two top-level keys. `pages` is a list in which every entry gives a `page_number`, an `image_width` and an `image_height`, with both dimensions measured in pixels. `form_fields` is a list with entries for the individual fields on the form. FORMS.md shows the first entry of `pages` like this:

```
{
  "page_number": 1,
  "image_width": (first page image width in pixels),
  "image_height": (first page image height in pixels),
}
```